**My plan was to push renewed certs tonight and have an admin register the new CA tomorrow morning. Is that fine for a Claude Enterprise MCP tunnel where the server certificate is ours?**

Reverse those two steps. The procedure for replacing the certificate authority (CA) of a supplied server certificate adds the new CA to the tunnel first, and you do that with an Owner (Owner or Primary Owner). The tunnel has a limit of two CAs, so confirm there is room for one more beforehand. After the CA is added, renew your server certificate from it on every install, not only one cluster or host. Check the renewed certificate using the new CA's `ca.crt`. Then move on to stopping the old certificate from being served.